**Should my webhook handler look up the storage bucket before it answers Anthropic, so it only acknowledges real failures?**

Reverse the order. Return `2xx` within 5 seconds, then look up the customer-owned storage bucket, which the Admin API calls External Storage. This holds for both `external_storage.failed` and `external_storage.recovered` (organization webhooks, beta on the Claude API).

Use the event's `data.id` as `external_storage_id`, authenticate with an Admin API key or an `org:admin` token, and send the beta header:

```http
GET /v1/organizations/external_storage/estrg_01SDCCSbTxrXDpWc1phhtcfK
anthropic-beta: efs-2026-10-01
```

The lookup couldn't confirm a failure in real time anyway, since it isn't a live test. `status.healthy` reports whether the bucket passed the latest check that reached a result, and `status.last_checked_at` reports when that check ran.